Reusing tool definitions between creating a message and counting tokens means dealing with two different union types in the Claude API's C# SDK. A developer does not need to hunt for the affected lines, since the C# compiler flags the difference when it has an effect. Message creation through `MessageCreateParams.Tools` expects `ToolUnion`, whereas token counting through `MessageCountTokensParams.Tools` expects `MessageCountTokensTool`.